# How to select samples with random and targeted methods

Operating effectiveness asks whether a control actually worked as designed throughout the testing period. The audit-support skill in the finance plugin of Anthropic's knowledge-work-plugins repository says it is evaluated by inspection, observation, re-performance and inquiry. The testing needs samples large enough to support a conclusion and must span the full period of reliance. Two of the skill's SOX 404 selection methods are described here.

**Draw a random sample.** This is the default for transaction-level controls with large populations.

1. Define the population as all transactions subject to the control during the period.
2. Number every item sequentially.
3. Select items with a random number generator.
4. Confirm that all items had equal probability of selection.

The result is statistically valid, defensible and free of selection bias. It requires a complete population listing and may miss high-risk items.

**Add a targeted (judgmental) sample.** Use this as a supplement to random selection for risk-based testing, or as the primary method when the population is small or highly varied.

1. Identify items with specific risk characteristics: dollar amounts above a defined threshold, unusual or non-standard transactions, period-end transactions (cut-off risk), related-party transactions, manual or override transactions, and new vendor or customer transactions.
2. Select the items that match those criteria.
3. Document the rationale for each selection.

Targeted selection concentrates on the highest-risk items and uses testing effort efficiently. It is not statistically representative and may over-represent certain risks.

The skill does not provide audit or legal advice, and qualified financial professionals should review the resulting workpapers.